**Model families and the reach of `inference_geo`**

Geographic control over inference, exposed on Claude Platform through the `inference_geo` setting of the data residency feature, is limited to select models. Sorting those models by family shows that the three platforms differ only in the Mythos line.

Fourteen models form a common core:

| Family | Versions |
| --- | --- |
| Claude Fable | 5.2, 5.1, 5 |
| Claude Opus | 5.6, 5.5, 5, 4.8, 4.7, 4.6 |
| Claude Sonnet | 5.6, 5.5, 5, 4.6 |
| Claude Haiku | 5.5 |

Claude Platform on AWS supports data residency on exactly this core, for the Messages API and Claude Managed Agents alike. It lists no Mythos model.

Claude Models on Google Cloud (Anthropic managed) adds Claude Mythos 5.2, Claude Mythos 5.1 and Claude Mythos 5, for seventeen models in total. Support there comes through the Messages API, with a restriction: neither workspace geo (where data is stored at rest) nor the workspace's inference geo settings can be configured.

The first-party Claude API has the full set of eighteen. It covers the core, the same three numbered Mythos models, and Claude Mythos Preview. The Messages API and Managed Agents share this one list.

Claude Mythos Preview therefore appears on a single platform. A developer who wants `inference_geo` with that model uses the first-party Claude API, since neither cloud platform lists it. Claude Mythos 5.2 is listed on two platforms, the Claude API and Anthropic-managed Google Cloud, and Claude Haiku 5.5 on all three.